**Test plan: proving that a Claude conversation survives save and reload**

This plan covers any persistence layer for the Claude API on models with preserved thinking, for example `claude-sonnet-5-6` or `claude-fable-5-2`. On these models, changing content that precedes a thinking block can invalidate the block, fail the prefix check and return a 400 error.

**Test 1: round trip.** Save a conversation, load it and build the next request. Assert that `system`, `tools` and all earlier `messages` equal the stored values. Resuming is simply the next request, so the store must hold exactly what was sent and received.

**Test 2: block fidelity.** Pass the serializer a turn containing a block type it doesn't recognize. Assert that nothing is dropped, reordered, merged or split, since any of these alters what precedes every later block.

**Test 3: empty thinking.** Load the fixture below and assert that the block with `"thinking": ""` survives. Losing every such block costs Claude that reasoning. Losing only some creates a gap that invalidates the thinking after it.

**Test 4: streaming.** With a hand-written stream parser, confirm that a thinking block that received no text is still recorded. The SDK's stream helpers keep it.

**Test 5: instruction order.** On a model that accepts system messages, assert that an operator instruction added during a tool loop comes third, after the assistant turn and the tool result:

```json
[
  { "role": "assistant", "content": [
    { "type": "thinking", "thinking": "", "signature": "..." },
    { "type": "tool_use", "id": "toolu_01", "name": "run_tests", "input": { "path": "tests/" } }
  ]},
  { "role": "user", "content": [
    { "type": "tool_result", "tool_use_id": "toolu_01", "content": "2 failed, 48 passed" }
  ]},
  { "role": "system", "content": "Plan mode is off. You can edit files." }
]
```